A managing director scrolls through a valuation spreadsheet on his laptop before a call. He wants to jump from the inputs to the forecast to the final answer without reading row labels, and he asks which blocks should get the heaviest outline.

Anthropic's financial-services repository answers this in its dcf-model skill, which instructs Claude on building discounted cash flow (DCF) models in Excel. The skill calls for thick borders of 1.5pt around the major sections of the model. There are five named sections: Key Inputs, Projection Assumptions, 5-Year Cash Flow Projection, Terminal Value and Valuation Summary. Each Sensitivity Analysis table also gets its own thick border.

Thick is the heaviest of the skill's three border weights, above medium (1pt) and thin (0.5pt). The skill makes borders mandatory, stating that models without professional borders are not client-ready.